**Q: Half of the events I log from a Claude Managed Agents session have a date in `processed_at`, and a few have `null`. Is the field optional?**

No, every event on a session's stream carries it. `processed_at` is an ISO 8601 timestamp that gets set when the event finishes processing. The `null` values belong to events that your client sent, such as `user.message` and `user.interrupt`, which are still queued behind earlier events. Once the agent processes one of them, the field is populated. Read `null` as "waiting in the queue", not as "missing data".

Three client-sent types don't wait at all: `user.define_outcome`, `user.custom_tool_result` and `user.tool_result` are processed on receipt, so they come back with the timestamp already set.